**Fetching the rest of a usage report**

When a token usage report has more rows than fit in one response, the Claude API returns every combination of the requested dimensions across several pages. To get the following rows from the beta Get Token Usage By Dimension endpoint (`GET /v1/organizations/analytics/usage`), read the opaque cursor in the response's `next_page` field and send it in the next request. The query parameter that carries this cursor is `page`, an optional string.

```
GET /v1/organizations/analytics/usage?starting_at=2026-04-01T00:00:00Z&group_by[]=session_id&limit=500&page=<cursor from next_page>
```